A statistics instructor wants an agent to add an explanatory note to each lab notebook. So far she has opened every Jupyter file by hand and pasted the text in.

The `NotebookEdit` tool in the Claude Agent SDK for Python changes a Jupyter notebook one cell at a time. Two inputs are required: `notebook_path`, the absolute path to the notebook, and `new_source`, the new source for the cell. The other three are optional:

- `cell_id`: the ID of the cell to edit
- `cell_type`: `"code"` or `"markdown"`
- `edit_mode`: `"replace"`, `"insert"` or `"delete"`

Adding her note as a new text cell uses an insert with the markdown type:

```python
{
    "notebook_path": "/home/lee/labs/lab3.ipynb",
    "new_source": "Check the sample size before running the test.",
    "cell_type": "markdown",
    "edit_mode": "insert",
}
```